**Q: How can I publish a new plugin for my whole organization from a script instead of clicking through a UI?**

Use the Create Plugin endpoint of the Claude Plugins API, `POST /v1/organizations/plugins`. One request creates an organization-owned Plugin together with its first version, because you upload that version's files in the same call. The body is `multipart/form-data`, not JSON, and it takes three parameters:

- `files[]`: the version's files, which must include the manifest `.claude-plugin/plugin.json`
- `marketplace_id` (optional): the plugin marketplace to create the Plugin in
- `release_notes` (optional): notes stored with the version

The response is a Plugin object. You need an Admin API key with the `write:plugins` scope, and the Plugins API is available to Claude Enterprise organizations only.